**Matching server tool calls to their results**

*I've always treated the block right after a `server_tool_use` as its result. Now I'm seeing a result block with no call in front of it. Is the Claude API dropping something?*

Nothing was dropped; position is the wrong key. A `server_tool_use` block, which records a call to a tool that Anthropic runs, is linked to its result by id: the result's `tool_use_id` equals the call's `id`. When Claude calls a server tool directly and one of your client tools in the same turn, the two halves land in separate responses. The call is in the first response, the result is in the second, and the second does not repeat the `server_tool_use` block. Remember the ids from the earlier response and match on those.